For an internal benchmark, an engineer at a ski-resort booking site wants two columns of results from Claude Fable 5.2 (`claude-fable-5-2`): one where the model reasons before replying and one where it skips reasoning entirely. She has been hunting for the switch that fills the second column.

No such switch exists. Claude Fable 5.2 has exactly one thinking mode, adaptive thinking, in which the model decides how much to think. It is always on, and a developer can't turn it off. Extended thinking, the manual `budget_tokens` mode on earlier models, isn't an alternative on Claude Fable 5.2 either.

A comparison she can run is across levels of the effort parameter, which controls thinking depth. On the Claude API the default for Claude Fable 5.2 is `high`, so her columns become the default level and whichever other levels she wants to test.